Lena administers Claude Code for a design agency and keeps a list of approved tool servers. She wants to know whether that list still shuts out the Artifacts feature, since she never added it there.

From Claude Code 2.1.337, it does not. The release changed `allowedMcpServers`, the setting that lists permitted MCP servers, so that it no longer blocks Claude Code's own Artifacts server. Leaving that server off the allow list is no longer enough to stop it.

Two controls still block it: `deniedMcpServers`, the setting that lists refused MCP servers, and the organization's Artifacts setting. If Lena wants the Artifacts server unavailable, she uses one of those two. If she wants designers to have it, she need not touch `allowedMcpServers`, but she checks that neither remaining control blocks it.